**Q: I take it every prompt in the Claude Code Migration Kit has been battle-tested, including the judge setup one?**

Not that one. `prompts/00b-judge-setup.md` builds the judge, which checks the port's behavior, before Step 1. It categorizes tests, rewrites them for portability under adversarial review, and validates the result against both the original and deliberately broken code. RUN-NOTES.md lists it as designed but not yet dogfooded: no run has exercised it, and the "validate against broken code" step in particular is new to the kit and unrun. The notes advise treating its output as a draft to debug until a future run dogfoods it, the same bar the survey-build path was held to before Run 3 exercised it.